**Two Claude Code output styles share a name in my monorepo. Which one applies?**

*We keep a style at the repo root, and one package defines its own under the same name. I assumed Claude Code only reads the root folder.*

It reads more than the root. Claude Code loads project output styles, the Markdown files that set Claude's role, tone, and response format, from every `.claude/output-styles/` directory between your working directory and the repository root. When several of those nested directories define a style with the same name, the one closest to the working directory is used. With the package as your working directory, you get the package's version of the style in place of the root's.